**`openssl req -x509` for the MCP tunnel CA**

`openssl req -x509` creates the self-signed certificate authority (CA) in the manual Docker Compose install of MCP tunnels on Claude Platform (research preview). It produces a 2048-bit RSA key and a certificate valid for 3650 days. Three extensions are passed explicitly so that the CA satisfies the tunnel's certificate requirements regardless of the distribution's `openssl.cnf` defaults.

```bash
openssl req -x509 -newkey rsa:2048 -nodes \
  -keyout data/ca.key -out data/ca.crt \
  -days 3650 -subj "/CN=mcp-tunnel-ca" \
  -addext "basicConstraints=critical,CA:TRUE" \
  -addext "keyUsage=critical,keyCertSign,cRLSign" \
  -addext "subjectKeyIdentifier=hash"
```